After a week offline, a host running an MCP client may hold a very old stream position, known as a stale cursor, and may want only recent events such as those from the last five minutes. The five-minute figure is just an example of a limit. MCP Events, the Beta extension that lets clients subscribe to upstream events, supports this kind of bounded replay. When resuming, the client sends its stale cursor along with `maxAgeMs`, which caps the age of the events it gets back.